A website-builder agent asks its senior reviewer model for help at odd moments: before opening any file, or over a one-line fix. The developer wants a sensible schedule.

Anthropic's suggested timing prompt for the Claude advisor tool (beta, type `advisor_20260301`, header `advisor-tool-2026-03-01`) supplies one for coding executors, the models doing the work. It has the executor orient first by finding files or fetching sources, then call the advisor before substantive work such as writing or editing. Further calls come when the executor is stuck, when it considers a change of approach, and when the task seems complete. One line of the system prompt text sets the minimum:

```text
On tasks longer than a few steps, call advisor at least once before committing to an approach and once before declaring done.
```

Short reactive tasks need no repeated calls, because the first call adds most of the value.